At Diego's company, all internet traffic leaves through a corporate egress proxy. He set `HTTPS_PROXY` on the machine running the self-hosted Agent Proxy, yet requests from Claude Code sessions still fail to reach their hosts.

The Agent Proxy ignores `HTTPS_PROXY` and `NO_PROXY` for several kinds of traffic and connects directly instead:

* traffic it forwards, including Anthropic API calls made by runners and sessions
* OAuth 2.0 token requests
* token requests that use a Google Cloud service account key from a secret reference in the secrets file

Changing those variables won't send this traffic through the corporate proxy. Diego needs to ask the network team for a direct route from the Agent Proxy's machine to the Anthropic API and to the hosts that sessions call. The variables still apply to other traffic, such as relayed GitHub traffic.